# Worked example: a quiet inbox on an MCP Events push stream

This trace follows SEP-3415, the MCP Events extension (created 2026-10-05, Final). The current MCP specification governs if it has since changed. The client uses Streamable HTTP, so it POSTs `events/stream` to the MCP endpoint. On stdio it would write the same request to stdin.

**1. Subscribe.** The client suggests a 15-second heartbeat through the optional `heartbeatMs`.

```json
{"jsonrpc":"2.0","method":"events/stream","id":1,"params":{"name":"email.received","arguments":{"from":"*@anthropic.com","redact_pii":true},"cursor":null,"maxAgeMs":300000,"heartbeatMs":15000}}
```

**2. Read the grant.** The server replies with `notifications/events/active` and `"heartbeatMs":15000`. It could have clamped the suggestion to bounds such as its CPU budget for idle streams, and the granted value is authoritative. Without a suggestion the server would have chosen, with 30 seconds as the recommended default.

**3. Wait.** No email matches for 15 seconds, so an SSE `data:` frame arrives:

```json
{"jsonrpc":"2.0","method":"notifications/events/heartbeat","params":{"cursor":"historyId_99850","_meta":{"io.modelcontextprotocol/subscriptionId":1}}}
```

The client stores `historyId_99850`, the position the server has checked up to. An event type without replay would carry `null` here. A `: keepalive` comment is not used, since it has no way to carry a cursor.

**4. Detect silence.** The client has disabled its default request timeout for this request, as it SHOULD. When 45 seconds pass without any message, three times the grant, it treats the stream as dead and reconnects with its cursor.

**5. Handle a gap.** Suppose the stored cursor has fallen outside the upstream's retention window. That is not an error. The server sends `notifications/events/active` with `truncated: true` and a new cursor, then continues delivering. That message also carries the granted `heartbeatMs`, as every `active` notification does.